# Briefing: From Sequencing Files to a Trained veloVI Model

**Subject.** The file `rna_velocity_velovi.md` is a reference within the scvi-tools skill of the bio-research plugin, published in Anthropic's knowledge-work-plugins GitHub repository. It covers RNA velocity analysis with veloVI and calls the method a deep learning approach that improves upon traditional velocity methods.

**Software.** The Python side of the workflow imports `scvi`, `scvelo` under the alias `scv`, `scanpy` under the alias `sc`, and `numpy`.

**Counting.** Before any model is trained, spliced and unspliced counts have to be generated on the command line. For BAM files, velocyto is run on Cell Ranger output together with a GTF file, and it writes a loom file with a layer for each kind of count:

```bash
velocyto run10x /path/to/cellranger_output /path/to/genes.gtf
```

The reference describes kb-python (kallisto|bustools) as faster. Its example uses the `lamanno` workflow, passes `spliced_t2c.txt` to `-c1` and `unspliced_t2c.txt` to `-c2`, and sets `-x` to `10xv3`:

```bash
kb count --workflow lamanno -i index.idx -g t2g.txt -c1 spliced_t2c.txt -c2 unspliced_t2c.txt -x 10xv3 -o output R1.fastq.gz R2.fastq.gz
```

**Modeling.** Once the counts are loaded into an AnnData object called `adata` and preprocessed, veloVI is told which layers to use, and the model is created and trained:

```python
scvi.model.VELOVI.setup_anndata(adata, spliced_layer="spliced", unspliced_layer="unspliced")
vae = scvi.model.VELOVI(adata)
vae.train(max_epochs=500, early_stopping=True, batch_size=256)
```

**Checking.** The reference inspects the run by plotting the `elbo_train` entry of the model's history with `vae.history["elbo_train"].plot()`.